Step 11, "Finalize go-live sign-off," makes up Phase 4 of the agent playbook from Anthropic's forward deployed engineering (FDE) team. The playbook says the go-live decision should be close to mechanical by this point, because stakeholders agreed to the acceptance criteria in Phase 2 and evidence against them was gathered in Phase 3. The team records the go/no-go decision together with the evidence, then finalizes sign-off from the business sponsor and any required governance stakeholders.